A gross margin bridge broken into volume, price, mix and cost is one of five things to consider when modeling a manufacturer or industrial company. The other four are how fully production capacity is utilized, raw material costs and pricing, models heavy in capital expenditure (CapEx), and working capital cycles. The list forms the Manufacturing/Industrial entry in Task 2 (Financial Modeling) of the initiating-coverage skill, located in the equity-research plugin of Anthropic's GitHub repository anthropics/financial-services.